**Q: Our company is on a usage-based Claude Enterprise plan. What are our session and weekly caps? I need to warn the team before they hit them.**

There aren't any to warn them about. An organization on a usage-based Claude Enterprise plan has no specific usage limits and is charged based on consumption instead. What's worth watching is how much the team consumes, which can be tracked in **Settings > Usage** (claude.ai/settings/usage). The five-hour session and weekly progress bars you may have heard about apply to Pro, Max, Ultra, Team and seat-based Enterprise plans, with verified Ultra accounts not seeing a five-hour session limit.